A sub-agent in the Claude Agent SDK for Python does not see the conversation history. Of everything said so far, it receives only the prompt passed to the `Task` tool, the tool that the main agent calls to invoke it. The main agent, by contrast, sees the whole history. This call from the Agent SDK workshop demo states the claims to check directly in the prompt given to the `fact_checker`:

```
→ calling Task(subagent_type='fact_checker', prompt='Verify: Q4 2025 revenue was $118M, embedded lending launched Feb 2026')
```